Rafael looks after shared tooling at an insurer on Claude Enterprise. He is not an Owner, yet he has been asked to publish the team's plugin collection, stored on self-hosted GitHub, for the whole organization on claude.ai.

Adding a GitHub Enterprise Server (GHES) marketplace in the claude.ai organization plugin settings has three prerequisites:

- The Owner role in the Claude organization, or a Claude Enterprise custom role whose **Libraries** permission is **Can manage**. The custom role is Rafael's route.
- His own GitHub Enterprise account connected to Claude, with read access to the marketplace repository.
- The GitHub App that links GHES to Claude Code installed on that marketplace repository.

With those in place, Rafael adds the marketplace and selects the GHES instance as its source. GHES support is available for Team and Enterprise plans.